**Why nothing changed after the announcement**

After reading that tool calls can now be screened by the server, Mei, who maintains a scheduling agent for a theater company, expected her ticketing tool to be checked. She had changed nothing in its definition, and she wonders whether screening is already on.

It isn't. In Claude Managed Agents, custom tools (the tools that the developer's app runs) default to the `always_allow` permission policy. Auto mode, which Anthropic announced in beta for custom tools on December 9, 2026, has to be turned on. Mei sets `permission_policy` in the tool's definition:

```json
"permission_policy": {"type": "auto"}
```

From then on the server checks each call, allowing those it judges safe, denying those it judges high-risk, and asking her when it can't tell. Her app must check `evaluated_permission` before running a call, and older SDKs can run denied calls, so she updates first.